Marisol runs operations at a furniture retailer. Whenever she wants Claude's help with a question about the business, she exports tables to spreadsheets, copies passages out of supplier agreements, and explains the company's margin formula again by hand. All of that material already lives in the company's Databricks workspace.

Claude's Databricks integration fits her situation. It gives Claude access to an organization's internal data through Databricks's Unity Catalog, and it covers the three kinds of work she does manually: analyzing databases, running custom business logic, and reading unstructured documents. Three Databricks servers are each added to Claude as a separate connector: the Genie Agent Server for plain English questions turned into SQL, the Functions Server for the company's own calculations, and the AI Search Server for indexed documents. An organization owner adds them, and Marisol then connects each one.